**Q: How do I put a whole piece of content directly into an MCP tool result, so the client doesn't have to go and fetch it afterwards?**

Return it as an embedded `resource`, the content type that inlines the full content in the tool result. Its shape, as given in the tool-design reference of the `build-mcp-server` skill (from the `mcp-server-dev` plugin in anthropics/claude-plugins-official), is:

```
{ type: "resource", resource: { uri, text|blob, mimeType } }
```

The outer object has `type: "resource"` and a nested `resource` object. That nested object holds a `uri`, a `mimeType` and the content itself, supplied as either `text` or `blob`. The contrasting type is `resource_link`, a pointer that the client fetches later. The reference recommends embedding when the content is small and always needed.